LB 525, Nebraska's Conversational AI Safety Act, is listed in the AI Governance Currency Watch, the file of fast-moving AI laws in Anthropic's AI Governance plugin (anthropics/claude-for-legal). According to the file, whose status is as of May 2026, the act was signed on April 14, 2026. It summarizes the law as covering two disclosures: disclosure to minors and a chatbot-is-not-human disclosure. The Nebraska Legislature is named as the place to verify it.